Marcus maintains an order-lookup service: a web handler queries a database, then calls Claude. He wants one timeline showing his code, the outgoing call and what Anthropic's servers did, and he is considering matching records by timestamp.

OpenTelemetry tracing makes that matching unnecessary. The Claude SDK tags every request with a `traceparent` header. The Claude API reads the header and parents its span (one timed step) under the SDK's span. SDK spans and API spans therefore land in a single trace, the tree of spans sharing a trace ID, next to Marcus's handler and database spans.

The two halves arrive by different routes: SDK spans through his own exporter, API spans through a destination registered in the Console. API spans exist on the Claude API only. Both halves were in beta as of October 13, 2026, so names and attributes can change.